**Q: New to Claude Science here. People keep saying "artifact." What counts as one, and am I stuck with whatever file type it comes in?**

In Claude Science, "artifacts" is the name for the figures, tables and other files that Claude makes from your analysis and sends to you in the chat. A figure from your latest analysis is an artifact, and so is a table of results. The original file type isn't fixed. When you need a file in another format, ask Claude for it.